**Q: There's a leftover `mcp-tunnel-setup` Job in my cluster after a bad install of the Claude Platform MCP tunnels chart. Is it safe to just rerun the install?**

Clean up first. On Helm, the setup component of MCP tunnels on Claude Platform (research preview) runs as a pre-install hook Job, and on failure the Job is left behind for inspection. Read its logs before removing it:

```bash
kubectl logs job/mcp-tunnel-setup -n mcp-tunnel
```

Helm doesn't manage hook resources, so deleting the Job is up to you. Run both commands before retrying:

```bash
helm uninstall mcp-tunnel -n mcp-tunnel
kubectl -n mcp-tunnel delete job mcp-tunnel-setup
```

After fixing whatever the logs revealed, install the chart again.